**Q: Newbie here! I added `json_response=True` to my MCP server, and now the log lines and progress messages my tool used to send while running never show up. I only see the end result. What did I change?**

You disabled streaming for responses to POST requests. On the StreamableHTTP transport, a Model Context Protocol (MCP) server that streams sends multiple SSE messages while a tool executes. With this `FastMCP` constructor argument, it returns only the final tool result as plain JSON:

```python
FastMCP(json_response=True)
```

Intermediate progress messages and log statements during execution are both dropped in this mode. If you want to see them as the tool runs, remove `json_response=True`.